`GET /incidents` lists PagerDuty incidents. As documented by the pagerduty-api skill in Anthropic's claude-tag-plugins repository, its filters are `statuses[]` (`triggered`, `acknowledged`, `resolved`), `service_ids[]`, `team_ids[]`, `user_ids[]` (currently assigned users), `urgencies[]` (`high`, `low`), `since` and `until` in ISO-8601, `date_range=all` and `incident_key`. It also accepts `sort_by` (`created_at`, `resolved_at` or `urgency`, followed by `:asc` or `:desc`), `include[]`, `limit` and `offset`. The companion endpoint `GET /incidents/count` applies the same filters and counts the matches.

```
GET /incidents?statuses[]=triggered&sort_by=created_at:desc
```